Downsizing is the Claude API's default response to an oversized image, meaning one that exceeds the model's edge or visual-token limit. Claude's pixel coordinates then refer to the smaller version, which is why they may need rescaling to match your upload. The default reaches only as far as the API's request limits, such as 8,000 px on the longest side; past them the request fails with a validation error. Images marked `"oversized_image": "error"`, and `tool_result` screenshots for the computer use and browser use toolsets, are rejected instead of downsized.